**Supplying AWS keys or a bearer token to the Claude apps gateway for Bedrock**

In production, an IAM role on the gateway pod is the recommended way to authenticate to Amazon Bedrock, not static keys inside a container image. Where keys must be passed, set the `AWS_ACCESS_KEY_ID`, `AWS_SECRET_ACCESS_KEY`, and `AWS_SESSION_TOKEN` environment variables, or name the credentials in `gateway.yaml` with `${VAR}` expansion. The fields are `aws_access_key_id`, `aws_secret_access_key`, and `aws_session_token`, or `aws_bearer_token` for a Bedrock API bearer token, and they replace the empty `{}` under `auth:`.

```yaml
upstreams:
  - provider: bedrock
    region: us-east-1
    auth:
      aws_bearer_token: ${AWS_BEARER_TOKEN}
```